**Q: Platform engineer here. Where does anthropics/financial-services keep the Managed Agent templates, and is there an example of passing work from one agent to another?**

The Claude Managed Agent templates for Claude for Financial Services live in `managed-agent-cookbooks/`, with one directory per agent. That is where you find `agent.yaml`, leaf-worker subagents, steering-event examples and per-agent security notes. Each template references the same system prompt and skills as its plugin counterpart. For handoffs, read `scripts/orchestrate.py`, a reference event loop that routes `handoff_request` events between agents via your own orchestration layer. The README notes that subagent delegation (`callable_agents`) is a Research Preview capability.